A beekeeping cooperative collects hive-inspection notes from its members and wants an agent, hosted by Anthropic, that turns them into a seasonal summary. The part-time developer has never set up such an agent and would rather answer questions than guess at a configuration.

The hosted surface is Claude Managed Agents (beta), which provides server-managed stateful agents with Anthropic-hosted tool execution, persistent agent configs, and per-session sandboxes. For a first setup, the `claude-api` skill has an onboarding flow: a walkthrough for creating a new Managed Agent that is driven by an interview. That format suits someone who knows the goal but not the steps.

The skill is an open-source Agent Skill that ships with Claude Code and needs no installation there. The developer starts the flow with one subcommand:

```text
/claude-api managed-agents-onboard
```